`com.anthropic.models.messages.OutputConfig` is the import that a Java program needs before it can set effort on a Claude API request. The class has its own builder, which takes one `OutputConfig.Effort` value: `LOW`, `MEDIUM`, `HIGH`, `XHIGH` or `MAX`. The finished object is handed to `.outputConfig(...)` on the request builder. No shortcut exists one level up, because `MessageCreateParams.Builder` does not define `.effort()`.

```java
import com.anthropic.models.messages.MessageCreateParams;
import com.anthropic.models.messages.OutputConfig;

MessageCreateParams params = MessageCreateParams.builder()
    .model("claude-opus-5-6")
    .maxTokens(16000L)
    .outputConfig(OutputConfig.builder()
        .effort(OutputConfig.Effort.HIGH)
        .build())
    .addUserMessage("Review this migration plan for gaps.")
    .build();
```